# Three ways to start Claude Code Remote Control from the command line

Remote Control is the Claude Code feature that connects claude.ai/code or the Claude mobile app to a session running on your own machine. It is available on Pro, Max, Ultra, Team, and Enterprise plans and does not work with API keys. On Team and Enterprise, an Owner must enable it first. The Claude Desktop app and the VS Code extension start it with the `/remote-control` command, and the CLI has three invocation modes.

**Server mode.** Run this in your project directory:

```bash
claude remote-control
```

The shorter `claude rc` is an alias. The process keeps running in the terminal and waits for remote connections. It prints a URL for connecting from another device, and pressing spacebar brings up a QR code for a phone. During an active remote session, the terminal reports connection status and tool activity.

**Interactive session.** Adding two dashes changes the behavior:

```bash
claude --remote-control
claude --remote-control "My Project"
```

This flag, also written `--rc`, opens a normal interactive Claude Code session with Remote Control enabled. You can type locally while the same session is reachable remotely. The optional argument names the session.

**From an existing session.** When a conversation is already under way, enter a slash command:

```text
/remote-control
/remote-control My Project
```

The short form is `/rc`. The Remote Control session that it starts carries over the current conversation history, and an argument becomes the custom title. The `--verbose` flag is not available with this command.